A researcher about to cite a paper heavily in a literature review may want to know whether its conclusions actually follow from its numbers. One way to find out is to list each statistical claim the authors make and repeat the analysis on their raw data. In Claude.ai, Claude does this work: it reads the manuscript and runs the statistical analyses on the user's uploaded data files at the same time.